The address comparison for the ID token's `email` claim in Sign in with Claude (beta) sets the bar that an authentication library must clear before you let it link accounts. Lowercase the letters A to Z in both addresses and no other letters, which rules out built-in case functions that might change more. Then require the complete addresses to be identical, with dots and anything after a `+` left in place. A library that matches more loosely could put a user into an account that belongs to another person.